**`Download timed out: exceeded the total deadline`**

`Download timed out: exceeded the total deadline` is the error from `claude install` or `claude update` when the Claude Code binary download stays connected but hasn't finished within 10 minutes. It differs from a dropped connection, since here the link to the server held. Run `claude update` again, this time from a faster or less throttled network.